**`baseUrl()` in the Anthropic Java SDK**

`baseUrl()` is the builder method that sets where an Anthropic Java SDK client sends its requests. Left unset, the base URL is `"https://api.anthropic.com"`. The same setting can come from outside the code, through the `anthropic.baseUrl` system property or the `ANTHROPIC_BASE_URL` environment variable. When both of those are present, the system property takes precedence. This example overrides the value temporarily on an existing client:

```java
AnthropicClient clientWithOptions = client.withOptions(optionsBuilder -> {
    optionsBuilder.baseUrl("https://example.com");
});
```